Parallel background sessions in Claude Code don't have to share a model; each can run on its own. To override the model for one session launched from the shell, add `--model` to `claude --bg`. Inside agent view (`claude agents`, research preview), switch between prompts in the dispatch input instead. For a refactor on Opus followed by a test run on Sonnet, enter `/model opus`, the prompt `refactor auth`, then `/model sonnet`, and finally the prompt `run the test suite`.